A token count for Claude belongs to one particular model, and it describes the text as measured for that model. To get a number that applies to the real request, decide first which model will perform inference, for example `claude-opus-5-6`. Then send that identical ID as `model` when calling the Claude API's token counting endpoint, `POST /v1/messages/count_tokens`.